**Scope of the prefix check**

The prefix check tests whether the content before a resent thinking block is unchanged, and it has two conditions for applying. A model with preserved thinking, such as Claude Opus 5.5 or Claude Opus 5.6, must have produced the block, and the request must go to one of those models. On the Claude API, other models, Claude Opus 5 for example, don't run the check. Thinking blocks that those other models produced aren't covered by it either.